**Handing a job to another system from a Claude tool in PHP**

Jobs on a remote system often take minutes, and async tools on the Claude Messages API let PHP code confirm the start now and report the outcome later. Three pieces are involved. A client with 10 retries is `new Client(requestOptions: ['maxRetries' => 10])`. The wait tool in `tools`, limited to 600 seconds per wait, is `WaitTool20261101::with(maxWaitSeconds: 600)`, using the class `Anthropic\Messages\WaitTool20261101`. The confirmation passes `status: Status::RUNNING` to `ToolResultBlockParam::with(...)`, where `Status` means `Anthropic\Messages\ToolResultBlockParam\Status`.